# How NVIDIA OpenShell controls an agent

NVIDIA OpenShell is open-source software under the Apache 2.0 license. Anthropic's Claude changelog entry of Sep 28, 2026 describes it as enforcing rules on what an agent can reach, and the description has three parts: where the rules are enforced, what they cover, and what happens when they are applied.

The place of enforcement is outside the agent. OpenShell applies the rules, not the agent that is subject to them.

Four kinds of resource fall under those rules: tools, files, network connections, and data. Together they define what the agent can reach.

When the rules are applied, OpenShell does two things. First, it blocks anything that a rule doesn't allow, so an action needs a rule permitting it before it can go ahead. Second, it logs every decision.

These behaviors line up with the two benefits that Anthropic names for Claude Managed Agents. Agents built with Claude Managed Agents already work in isolated sandboxes, meaning separated environments in which an agent does its work. When OpenShell serves as the runtime for a self-hosted sandbox (public beta as of Sep 28, 2026), a team can limit what an agent can do and review what it did. Blocking unallowed actions corresponds to the limiting, and the log of decisions corresponds to the reviewing.